**Does Anthropic keep the advice once the request ends?**

Nothing is stored server-side after the response. The output of the advisor model, the more intelligent Claude model that guides a faster executor model during generation, is delivered within the API response. For anyone checking data-retention terms, the feature involved counts as eligible for zero data retention, abbreviated ZDR, although Covered Models are subject to restrictions. Its name is the advisor tool, and it is in beta on Claude Platform.